A cloud administrator is about to enable usage analytics for Claude Desktop, which her company runs on Amazon Bedrock for one group and Google Cloud for another (Desktop 3P). She wants to know whether cloud account details travel in the usage reports sent to Anthropic.

They can, through the model identifier. Each report includes it exactly as the provider or configuration names the model. On Amazon Bedrock, that may be an inference profile ARN, which contains the AWS region and account ID. Claude Desktop 1.52386.0 and later mask the account ID before sending, so she should check that the Bedrock group runs at least that version if she wants it masked. On Google Cloud, the identifier may be a resource path that includes the project ID.